**`name` and `description` lengths for runs and phases**

The `name` and `description` fields (`Name` and `Description` in the C# and Go SDKs) label a workflow run and each of its phases in Claude Managed Agents (beta). A workflow run executes a program written by an agent, and phases are stages of it, such as "Read the contracts". The server shortens `name` to 64 characters and `description` to 256 characters, for runs and phases alike.